Claude Opus 5 (`claude-opus-5`) has a higher per-token cost than its replacement, Claude Opus 5.6. For Messages API code, the move brings several changes, three of which stand out. Thinking cannot be disabled on Claude Opus 5.6, a tool call cannot be forced, and the default effort level is lower than on Claude Opus 5. To get less thinking, lower the effort level, and to get a tool call, ask for it in the prompt.